A team using Claude Code needs one shared place for how the project is built and tested, how things are named, which architectural decisions were made, and which coding standards and workflows apply. Since source control distributes that file to every teammate, individual tastes don't belong in it. Create it at `./.claude/CLAUDE.md` or at `./CLAUDE.md`; either path works for what Claude Code calls project instructions.